The promptable or non-promptable label on Claude Platform is assigned according to what an offering's end customers, the people who use a developer's product, are able to do. Anthropic lists sample products such as video generators, fraud checks, and meeting recaps, and each one is a typical version that was run through the test described in "Promptable and non-promptable offerings". A developer's own product may behave differently from the typical version, and in that case its actual behavior for end customers decides the label.